**Two free choices on the diagnosing side**

The diagnosing side of `/claude-api hillclimb` is the work of reading a Claude app's eval transcripts and proposing the next change. Two things about it can be chosen freely unless the user objects. The model doing the reading need not be the model under test, and a stronger one is often worth using. The proposal need not be prose: a helper script, code snippet or worked example is the right output when it guides the model better than another paragraph of instructions.